**Weird one: POSTs to a host worked fine from Claude Tag, then I added an allow entry for it and now they're refused. How can allowing something break it?**

Your new entry most likely took the default methods. In the Claude Tag API (beta, Claude Enterprise organizations only), an allow entry created without `methods` covers just `GET`, `HEAD` and `OPTIONS`. In an Anthropic-hosted environment, a `POST` that only the environment's network access setting used to permit now targets a method-limited host. It's refused unless a different allow entry or a Bundle credential matches it. Add `POST` to the list in `match`, or send `null` for every method:

```json
{"methods": ["GET", "HEAD", "OPTIONS", "POST"]}
```